**Launching Claude Code with different tool search behavior**

Suppose you want Claude Code to load every MCP tool upfront, or to start deferring tools only once their definitions reach 5% of the context window. Either choice can be prefixed to the launch command or written into the `env` field of settings.json. Both routes assign a value to the same variable, `ENABLE_TOOL_SEARCH`: `false` disables tool search entirely, and `auto:5` sets the 5% threshold.

```bash
ENABLE_TOOL_SEARCH=false claude
ENABLE_TOOL_SEARCH=auto:5 claude
```